"What should we remember from this?" is the question Zapier's Head of Product Marketing, Joe Stych, puts to Claude at the end of each Claude Cowork session, so that Claude captures it and later sessions build on earlier ones. The habit counters what he sees as the biggest mistake users make, which is treating Cowork as a conversation that ends. His homepage concepting also avoids fresh prompting on every run because the team's way of writing and thinking about positioning is kept in reusable instructions, called custom skills.